**Handling millions of lines and ranking systems by size**

A team facing a system in the millions of lines should take on a single module or unit at a time, according to the README of the Code Modernization plugin. A team that wants to rank its systems against each other can use a relative figure that the plugin computes. That figure must not be read as a timeline or a price. It is the size index, and the `assess` step reports it.